**How stable are the file events?**

*I'm building an internal Python library around self-hosted Claude Managed Agents and want to expose `session.files_synced`. Is it final, and is there a class to import?*

It isn't final. File events such as `session.files_synced`, which reports that a turn's outputs finished copying, are in preview and subject to change. They require `self-hosted-files-2026-12-09` in the `anthropic-beta` header.

The SDK has no type for this event, so Python code names it in a plain list of strings:

```python
betas = ["managed-agents-2026-04-01", "self-hosted-files-2026-12-09"]
event_types: list = ["user.tool_result", "session.files_synced"]
events = client.beta.sessions.events.list(
    session_id, types=event_types, order="desc", limit=1, betas=betas
)
```

Point `client` at your own server, because the hosted service refuses that files beta.